**When I send Claude an image, what comes back, and roughly how many tokens did a real example use?**

You get an ordinary Messages API response, with no special shape for images: `type` is `message`, `role` is `assistant`, and Claude's description sits in a `text` block within `content`.

For a sense of scale, Anthropic's example sent one image, a sunset illustration, with the question "What is in the above image?" to `claude-opus-5-6`. These fields come from that response:

```json
{
  "model": "claude-opus-5-6",
  "stop_reason": "end_turn",
  "usage": {
    "input_tokens": 1030,
    "output_tokens": 350
  }
}
```

That's 1030 tokens in and a 350-token description out, ending with `end_turn`. Those counts belong to that one request, so check `usage` in your own responses to see your figures.